Prompt injection defense is Phase 4 of the agent implementation workflow in Anthropic's "Zero Trust for AI Agents" guide. Defenses must address both direct attacks through user input and indirect attacks through external data sources. According to the guide, three measures greatly reduce the risk: input isolation, which treats all natural-language inputs as untrusted; constitutional classifiers, AI-based systems that scan prompts and responses for manipulation attempts; and limiting attack surfaces. These come in addition to escalation triggers and scope limitations.